**I set our Claude API OpenTelemetry destination to Full content specifically so we could read prompts and responses in our traces. Spans arrive fine, but neither is in them. Did I misconfigure the collector?**

Not necessarily; the cause may be at the organization level. If a destination (the OTLP endpoint that the Claude API exports spans to) is set to **Full content** and its spans still have no prompts or responses, your organization might have a HIPAA or FERPA data-handling restriction with Anthropic.

Find out whether such a restriction applies to your organization before reworking the collector. For HIPAA in particular, OpenTelemetry tracing on the Claude API isn't HIPAA eligible, though HIPAA organizations can export metadata.